**Several load thresholds broken in one MCP Inspector run**

Take a load run that exceeds both `--load-max-error-rate` and `--load-max-p99`. The MCP Inspector still prints the whole summary, then exits `10`. Both breaches are listed in the message on stderr, but a single code is reported, `load_error_rate_exceeded`, because error rate ranks ahead of p50, p95, p99 and throughput, in that sequence. That value is the `code` field of the error envelope.